**Citations compatibility in the Claude API: three examples that work, one feature that fails**

Citations, supported by all active Claude models, attach supporting passages from supplied documents to Claude's claims. They work together with other Claude API features, among them batch processing, token counting and prompt caching. Structured outputs, which holds a response to a strict JSON schema, is incompatible. A request that enables citations on a user-provided document and also asks for structured outputs is rejected with a 400 error.